Seven days is the limit on undoing the removal of an organization from Claude Console; after that point, the action is irreversible. A team that still needs data from the organization should not depend on getting it restored later. The safeguard is to back up whatever data is necessary first, and only then have a Console Admin proceed with deleting the Claude Console organization.